**Matching sign-in behavior to an authentication type in Claude**

When every person using a Claude connector should sign in under their own account, the MCP (Model Context Protocol) server behind it uses OAuth 2.0. When Claude should attach a fixed secret as a request header each time it calls the server, the approach is a static credential. A server that is open to Claude without any check uses no authentication. Before committing, a developer should confirm whether the chosen type is one that requires contacting Anthropic, because some supported types do.